Rafael runs engineering operations and is puzzled: a shared API key made thousands of calls, but his "who spent this" breakdown lists people and service accounts, with very little under the key itself. He is grouping the Claude API's Get Cost By Dimension endpoint (beta) by actor, meaning the identity that usage is attributed to.

```http
GET /v1/organizations/analytics/cost?starting_at=2026-09-01T00:00:00Z&group_by[]=actor
anthropic-beta: analytics-usage-cost-2026-08-24
```

`group.actor` follows an order of precedence. It names the user if one is attributed; otherwise the service account; otherwise the federated (cloud-platform) identity; and only then the API key. A key appears as the actor only when none of the first three applies, which explains what Rafael sees. To total everything a key authenticated, regardless of attribution, he can use `group_by[]=api_key_id`. Either request needs an Admin API key or the `read:analytics` scope.